# Operations memo: Claude Code changes affecting reports, traces and alerts

**To:** platform administrators
**Covers:** Claude Code 2.1.353 (December 18, 2026) and 2.1.354 (December 21, 2026)

**Cost reporting.** Code Review admin settings offer a cost CSV. Version 2.1.353 added a "Pull request" choice to it, which produces one row for each pull request reviewed in the dates you choose. Every row carries that pull request's review count and cost. Use it to see which pull requests accounted for spending in a period.

**Tracing.** Version 2.1.354 changed detailed beta tracing. Setting `OTEL_LOG_ASSISTANT_RESPONSES=0` began to leave `response.model_output` off request spans as well. If a dashboard depends on that attribute, either unset the variable or set it as follows:

```bash
export OTEL_LOG_ASSISTANT_RESPONSES=1
```

**Alerting.** On the self-hosted runner, version 2.1.354 reworded the error raised when a repository setting is refused. The new message names the file and the entry. Update any alert that matches the old text so that it looks for `[runner:session] repo-committed`.

**Model retirement.** Version 2.1.353 added retirement warnings for Claude Opus 4.1. The release listed two dates: the model was retired on Vertex on September 14, 2026, and its Bedrock retirement was set for January 8, 2027. Users who see the warning can change models with `/model`.